Mei is writing a reusable Terraform module for a university research lab. It passes details about the lab's agents to other modules, so she has to declare a type for every field, and she assumes that anything called a version is numeric. With the `anthropic_beta_agents` data source of the Anthropic Terraform provider (public beta), that assumption fails for skills.

The two nested attributes of a skill entry, `items.skills.anthropic` and `items.skills.custom`, have the same pair of read-only fields: `skill_id` (String) and `version` (String). A predefined workflow agent, which is a saved agent that a run's plan can use, differs: its `version` is a Number.

```text
items.skills.anthropic.version   String
items.skills.custom.version      String
items.multiagent.multiagent_20261001.workflows.enabled.predefined_agents.version   Number
```

Mei therefore types both `skill_id` and a skill's `version` as strings and keeps the numeric type for the predefined agent's `version`.